A language-tutoring site in Ruby has working Google credentials and the right project, yet its Claude client raises an error. The developer assumed that naming the Google Cloud project was enough.

On Claude Models on Google Cloud (Anthropic managed), the Anthropic-operated Claude API reached through a Google Cloud project, the client also needs an Anthropic workspace ID. It reads this from `ANTHROPIC_GOOGLE_CLOUD_WORKSPACE_ID`. The value is required unless a base URL has been set through `ANTHROPIC_GOOGLE_CLOUD_BASE_URL`. With neither one, the client raises an error, which is what the tutoring site hit.

The developer has no base URL configured, so he supplies the workspace ID:

```bash
export ANTHROPIC_GOOGLE_CLOUD_WORKSPACE_ID=wrkspc_...
```

The beta Ruby client then has what it needs to build the endpoint:

```ruby
client = Anthropic::GoogleCloudClient.new
```